The minimum age requirement access restriction is a block that can appear in the Claude mobile app. It can prevent two actions: creating a new Claude account and signing in to an account that already exists. The restriction enforces Anthropic's rule that all Claude users be at least 18 years old, and it appears when the app store on the device has identified the user as under 18.